The `Verified` column appears in the `Review` sheet of the tabular-review skill's Excel workbook after each group made up of a data column and its hidden `_source` column (the one holding the quote and location). According to the skill's Excel Output Spec in anthropics/claude-for-legal, it starts blank and the reviewer fills it in. Dropdown validation limits the choices to `✓`, `✗` and `?`.